While documenting a recipe suggestion app, a developer fills in an internal table that lists each outside service the app calls and how that service is classified for data retention. The app's only use of Claude is simple: it sends a list of ingredients and gets a recipe back.

Those calls go through the Messages API, Anthropic's interface for prompting Claude directly. Standard Messages API calls for generating Claude responses are eligible for ZDR (zero data retention). The eligibility carries a condition: restrictions apply to the models that Anthropic designates as Covered Models.

An accurate table entry therefore has two parts. It records that standard Messages API calls are ZDR eligible, and it records that Covered Models are subject to restrictions. The developer then checks whether the model named in the app's requests is a Covered Model before treating the entry as complete.